# Decision Guide: Filling a Connector Category During Small Business Onboarding

The `smb-onboard` skill in Anthropic's Small Business plugin links tools by category. Its connector priority matrix turns the owner's primary headache into two categories to connect first and a prove-value recipe, the first real run. Under the plugin's `shared/connector-neutrality.md` file, no vendor is ever recommended inside a category. The same rule shapes the interview question about existing tools, which Claude is told to ask by category (bookkeeping software, email, online store or point of sale, CRM, team chat) and never by product name, so that vendor names come from the owner.

To fill a category, the checklist has Claude start by asking, for instance, "What do you use for bookkeeping?" One of three paths follows, taken in this order and said once, with the trade-off in one line.

**Does the plugin have a connector for that tool?** If so, guide the connection.

**Is the connector missing?** Offer `build-connector`, which checks the connector directory and otherwise connects through Zapier. State what the connection unlocks and what it costs in setup time.

**Does the owner decline the Zapier connection, or have no tool in the category?** Run the recipe's zero-connector path, using a CSV or pasted text, and move to the next category. When explaining what would make the result deeper, name the category and not a product.

**Is the owner on an unsupported tool?** Never suggest switching to one that the plugin supports.

**Does the owner ask "which one should I get?"** The checklist treats this as an explicit invitation. Claude describes what each connector in the category unlocks, alphabetically and in the same number of words each, and leaves the choice with the owner.